**I never touched my session code, yet new Claude Managed Agents sessions started behaving differently after a colleague updated the agent. We pass `agent: "agent_abc123"`. I thought an ID meant a fixed config?**

The ID identifies the agent, not one version of it. In Managed Agents (beta), a plain string in the `agent` field of `POST /v1/sessions` is shorthand for the agent's latest version. Your colleague's update created a new version, so sessions created afterward picked it up. Sessions that were already running kept the version they started with.

To select a specific version, switch to the object form:

```
agent: {type: "agent", id, version}
```

Use the string when new sessions should follow updates, and the object when they should stay on a version you chose.